**One scale factor covers points and close-ups**

With 1280x720 screenshots of a 2560x1440 display, a desktop driver doubles each incoming point, and it doubles both corners of a requested close-up area as well. After that image goes back, `claude-opus-5-6` and the other supported models keep addressing the full screenshot, so later clicks are doubled as before. Only clicks and scrolls lacking a `coordinate` skip the arithmetic, since they happen at the cursor. In the beta computer toolset (Python and TypeScript SDKs), the close-up tool is `zoom` and the area field is `region`.